A travel company calls Claude through Vertex from Python. Its platform engineer, Mateo, is opening a second deployment next to the company's European servers and wants requests from it to be served in the EU. His project uses version 0.89.0 of the Anthropic Python SDK.

Vertex location support reached the Anthropic Python SDK in three steps:

- Version 0.56.0 (2025-07-01) added the global region endpoint.
- Version 0.89.0 (2026-04-03) added the US multi-region endpoint.
- Version 0.94.0 (2026-04-10) added the EU region.

Mateo's current version already covers the global endpoint and the US multi-region endpoint, but it predates the EU region by a week. For the new deployment he should upgrade to at least 0.94.0.